Until you've ruled out a rollback from self-hosted Claude Managed Agents 0.20.0, a custom authorization service has to work with either release. The old release keeps using the earlier action names, so don't delete them. The new names go alongside them in rules and grants, added before the servers are upgraded, and you can find their table by looking up `authorizer@v1` in the new archive's documentation. The same two-version tolerance is needed wherever the service or a proxy in front of it inspects the header `X-Cma-Extension-Interface`.